**A reviewer asks why there are two**

During review of a setup script for a library's book-recommendation chatbot, a colleague flags a line that turns on two Google Cloud services and asks whether the long, odd-looking one can be dropped.

It can't. Each project that calls Claude Models on Google Cloud (Anthropic managed) needs both services enabled, and they do different jobs:

| Service | Job |
| --- | --- |
| `claude.googleapis.com` | Serves the API and defines the IAM permissions. Without it, calls fail. |
| `anthropic-managed-claude.cloudpartnerservices.goog` | The Marketplace service that attributes the project's usage to the subscription. |

The first makes the chatbot's requests possible, and the second ties the project's usage to the library's Google Cloud Marketplace subscription. The requirement is per project, so any further project that the library uses to call Claude needs the same pair.